**Q: Is the Claude Security plugin's attack surface analysis all-or-nothing? I assumed I'd have to sit through every stage even if I only care about one.**

It is not all-or-nothing. The attack surface analysis in the Claude Security plugin for Claude Code has three stages, and you can ask for one or two of them alone. A full analysis runs them in this order:

1. Default attack surface reduction
2. Early reachability audit
3. Configuration interaction audit

If, for example, your only concern is combinations of options that silently switch off a security feature, you can ask for just the configuration interaction audit, which is the stage that looks for them.